**Which setting points Claude Desktop at Bedrock, Vertex or our own gateway?**

In Claude Desktop on 3P (the third-party deployment of the app), that is the managed-configuration key `inferenceProvider`, labelled "Inference provider" in the app. It selects the inference backend, and setting it activates third-party mode. The key is an enum, available since version 1.2581.0, and it takes exactly one of eight values:

- `gateway`
- `anthropic`
- `anthropicAws`
- `bedrock`
- `mantle`
- `vertex`
- `anthropicGoogleCloud`
- `foundry`

For the three backends you named, the values are `bedrock`, `vertex` and `gateway`. Copy the value with its exact spelling, including the capital letters inside `anthropicAws` and `anthropicGoogleCloud`. You can set the key in an MDM profile or the local configuration file, return it from a bootstrap server, or use it with the Admin Console.